An IT manager at a logistics firm has a list of recurring jobs that her team runs by hand, and few of her staff write code. She wants to know whether any vendor has used AI to put automation within reach of people like them.

Tines is one such vendor. It is a workflow orchestration and automation platform that security and IT teams use to build, run and monitor their most important workflows. Anthropic's customer case study lists Tines as a medium-sized software company located in Europe, with AWS as its partner. Tines uses Claude in Amazon Bedrock to help make complex automation accessible to non-technical users, and it does this while maintaining enterprise-grade flexibility and security. The case study describes Claude as a foundational part of the Tines platform.